Resource-named ID fields, like `data.session_id`, tell a Claude Managed Agents webhook handler which object to retrieve. Each is named after the kind of resource it identifies. The handler first reads `data.type` to learn what happened, then uses the matching field for the lookup, leaving the deprecated `data.id` alone. In a Python handler built on the Anthropic SDK, where `event` is the result of `client.beta.webhooks.unwrap()`, a session event leads to this call:

```python
data = event.data
if data.type == "session.status_idled":
    session = client.beta.sessions.retrieve(data.session_id)
```